Waiting for a Claude API stream to finish can tempt a TypeScript developer to build a `new Promise()` around `.on()` handlers and resolve it by hand. Avoid that pattern. A stream may complete, fail or be aborted, and the Anthropic TypeScript SDK already covers all three states in one method, `finalMessage()`. The hand-written promise is replaced by a single line:

```typescript
// stream was returned by client.messages.stream(...)
const finalMessage = await stream.finalMessage();
```